The output style picker and the theme picker in Claude Code both changed in version 2.1.286. The output style picker began opening on the current style instead of Default, with each style's description on the line under its name. The theme picker became a scrolling list that fits the terminal instead of pushing the preview off screen. In both pickers, number keys no longer make the selection.